# Code review: adding `.mcp.json` for Claude Code

**Change under review:** a new `.mcp.json` in the project root, defining two MCP (Model Context Protocol) servers that give Claude Code extra tools.

```json
{
  "mcpServers": {
    "claude-code-docs": {
      "type": "http",
      "url": "https://code.claude.com/docs/mcp"
    },
    "playwright": {
      "type": "stdio",
      "command": "npx",
      "args": ["-y", "@playwright/mcp@latest"]
    }
  }
}
```

**Choice of file.** Approved. Claude Code uses one JSON format for server entries at local, project and user scope, but this project-scope file is the one most worth writing by hand. It is checked into the repository, so it serves as configuration-as-code for the team.

**Structure.** Both servers are keyed by name under the top-level `mcpServers` object, and the fields match the types. The HTTP server has `url`, the endpoint Claude Code connects to. The stdio server, a local process, has `command` and `args`, which describe the program Claude Code runs.

**Testing.** Please confirm that you tested in a new session, because Claude Code reads `.mcp.json` at startup. Approve the servers if asked, then run `/mcp` and check that each shows as connected.

**Future edits.** A malformed entry does not disable the whole file. Claude Code skips that entry and loads the rest, so a mistake can be easy to miss. Run `claude mcp list` from a shell after editing, and look for a parse warning, which names the offending field.

**Cloud sessions.** Once this file is committed, a Claude Code cloud session with one repository loads it, provided the session is outside a project's threads. Cloud threads in a project use your claude.ai connectors instead of this file.